**Q: I figured computer use was a fixed cost: declare the tool, pay once per request, done. Why does a long desktop task keep getting pricier?**

The declaration is only the starting cost. Claude's computer use tool follows standard tool use pricing, so you pay for input and output tokens, and a running task keeps producing more of them. Screenshot and zoom images that come back in tool results are billed as image input. Tool execution results returned to Claude consume tokens too.

Other tools in the same request add to this. If your agent also has the bash tool or the text editor tool, each carries its own token cost. On Claude 4.7 and later models, for instance, the bash tool definition adds 325 input tokens.